Thoroughness and token efficiency pull against each other in an agent, and a developer may want to lean toward one or the other. The Claude API control for that tradeoff is the effort parameter. To adjust it, put an `effort` value inside `output_config`, following the form `output_config: {effort: ...}`. Values include `medium` and `max`.